A legacy recruiting assistant rewrites earlier messages in its history, and the team cannot fix that soon. Its Claude API requests are being refused, and they want it running again while understanding the cost.

The cause is the preserved-thinking check, which ties each thinking block to the conversation that produced it. Where the check is enforced, a request with an invalid history edit is rejected by default. The team can opt into dropping the failing blocks instead. That option needs a request field and a beta header, and the same header is required to get the response's list of dropped blocks. Both are documented at `https://platform.claude.com/docs/en/build-with-claude/preserved-thinking/prefix-checks.md`, along with which models are checked. Dropped blocks are unbilled. The session can still cost more overall, because the model may think again to rebuild the reasoning it lost.